**Reviewing a Claude Opus 5.6 migration PR for a service with strict tools and MCP servers. What would you flag?**

Four things, if the Messages API service comes from Claude Opus 5.5, 5, 4.8, 4.7, 4.6, 4.5, 4.1, Claude Sonnet 5.5, or Claude Sonnet 5.

On the schema side, flag nonstandard keywords such as `nullable` in output schemas and strict tools, because they must be removed. Also look for a code path that handles output that fails the schema, which you need with structured outputs or strict tools.

On the MCP (Model Context Protocol) side, confirm that tool lists are pinned if the service uses the MCP connector. Pinning is in beta. Finally, any MCP server whose name the API rejects has to be renamed.